**Q: My Enterprise Admin API key can edit every other domain entry in the Bundle, so surely `domain_read_only` is a bug?**

It isn't a bug; the code describes the entry itself. The Claude Tag API, which is in beta for Claude Enterprise organizations only, returns `domain_read_only` with status `400` when a request tries to update or delete a read-only domain entry. The accompanying message uses the term "Bundle Domain" for a domain entry:

```text
the Bundle Domain is read-only
```

Make the edit or the removal in claude.ai instead. If you look there and the entry isn't listed, ask your Anthropic account team.